Every September, a ski resort operator invites a wave of seasonal staff to Claude Enterprise. The onboarding script sends plain invites without trouble, but someone then places each person in the right group by hand. The developer wants each invite to carry its group and the `managed` role from the start.

The script's Enterprise Admin API key has only `write:members`, the scope that changes member roles, removes members, and creates and withdraws invites. That is half of what the job takes. Assigning the `managed` role, whether on an invite or on a role change for an existing member, requires both of these scopes:

* `write:members`
* `write:rbac_groups`, which creates, renames, and deletes groups and adds and removes group members

Assigning groups on an invite takes the same pair. Only the primary owner can select them, since an organization owner is limited to Compliance API scopes.